**Q: Our roadmap lives in a messy spreadsheet and we haven't hooked up any tracker. My understanding is that the roadmap-update skill can still work from that. Correct?**

Correct. With no project management tool connected, the roadmap-update skill in Anthropic's Product Management plugin has Claude ask you to describe, paste or upload the current roadmap, and to accept any format: a list, table, spreadsheet, screenshot or prose description.

A connected project tracker changes the first step. In that case the skill tells Claude to pull current roadmap items with their statuses, assignees and dates, to identify items that are overdue, at risk or recently completed, and to surface any items that lack a clear owner or date.